The Analytics API comes with the Claude Enterprise plan and gives programmatic access to aggregated engagement and adoption metrics for the organization. It is listed among the features that Enterprise adds to the Team plan. It is distinct from the Enterprise Compliance API, which is the interface for usage data such as activity logs, chat histories, and file content.